**Q: Honestly, documenting a little slash command feels like a chore. What's the case for putting in the effort?**

The argument made by the command-development skill in Anthropic's plugin-dev plugin is that documentation lets people help themselves. Its documentation-patterns reference for Claude Code slash commands ends with this sentence: "With good documentation, commands become self-service, reducing support burden and improving user experience." The skill therefore claims two benefits, less support work and a better experience for users. It also says that well-documented commands are easier to use, maintain and distribute, and that documentation should be embedded in the command itself so users and maintainers can reach it immediately.